`.analytics`, `.rbac_groups`, `.rbac_roles` and `.spend_limits` are accessors under `client.beta.organization` in current Anthropic SDK releases, and they provide endpoints for Claude Enterprise organizations. The first reaches the Claude Enterprise Analytics API. The two RBAC (role-based access control) accessors cover groups and roles respectively, and `.spend_limits` covers spend limits.